**End conditions and who closes a Claude Tag thread**

The end condition of a Claude Tag task (Claude Tag is Claude in Slack) decides who can close the task's thread. Three kinds of condition have a closer:

- An objective check passes. Claude closes the thread on its own. Example: "Done when CI is green".
- The requester approves a prepared result, which takes one click. Example: "Draft the status memo and post it here for approval".
- The requester chooses between options, which takes one word. Example: "Research approaches A and B and recommend one".

An objective check only works when Claude can observe it.